Running an agent's tools on your own infrastructure does not require running the agent loop there as well. A self-hosted sandbox keeps tool execution on your side while Anthropic hosts the loop. If you would sooner not host tool execution either, an Anthropic-managed cloud sandbox handles it. Both arrangements are options of Managed Agents, the alternative to hosting the Claude Agent SDK yourself.